Wen reviews every change Claude proposes to her research group's simulation code. In VS Code she clicks into the side-by-side comparison to read it closely, then wants to approve it from there. She also notices that a small bin symbol on each change has gone.

Claude Code 2.1.336 changed the VS Code extension in both places. In chat tabs, a diff's Accept and Reject icons and commands now work after a click into the diff, so Wen can click in, read and then decide. In the chat itself, Ctrl/Cmd+W closes the chat.

The trash icon on each change in a proposed diff became a chevron. Clicking the chevron folds the bar, and the gutter icon, in the editor's margin, unfolds it again. Wen can fold a bar out of her way and bring it back when she needs it.